**Marking an MCP tool result as a failure**

A sentence such as "No room has the ID 612" can pass for a successful answer if nothing in the tool result flags it as a failure. The reverse gap is also a problem: a result flagged as failed but carrying no explanation leaves Claude to guess the cause. A failed result from an MCP (Model Context Protocol) tool therefore needs the message and the flag together. The flag is the `isError` field, which appears in every tool result and is true for a failed call.